**`OSError` is a placeholder in the token write loop**

`OSError` stands in for your secret store's own error type in Anthropic's Python refresh sample for Linked billing (Claude Platform OAuth, beta), so replace it. After a successful refresh, the loop tries `save_tokens()` five times, waiting 1, 2, 4 and 8 seconds between attempts. If all five fail, it raises `RefreshOnHoldError` with `new_tokens` set: only the write failed, so store those tokens and don't refresh again.

```python
for attempt in range(5):
    try:
        save_tokens(connection_id, tokens)
        return tokens.access_token, tokens.expires_at
    except OSError:  # your secret store's error type
        if attempt < 4:
            time.sleep(2**attempt)
```